Whether to edit the system prompt, a skill file or the agent harness is only the second decision when improving a Claude-powered app against an eval. A loop that trims cost runs differently from one that lifts a quality score, so the objective has to be settled first. Candidates for that objective are listed from the metrics and perf (performance) fields that the eval actually captures. The chosen objective is the goal of the eval hill-climb, the repeated run-change-rerun process started with `/claude-api hillclimb`.